An accountant using Claude Cowork for revenue recognition intake can let ordinary contracts pass while still deciding the odd ones personally. What counts as ordinary is set by the team's own ASC 606 policy memo, for example a file named asc606-policy.md placed in the working folder, which defines a standard pattern. Deals outside that definition land on the accountant's desk because the contract to ledger prompt asks Claude to flag the exceptions.